`scvi.model.VELOVI` is the class that the scvi-tools skill's veloVI reference, in Anthropic's bio-research plugin, uses for the veloVI RNA velocity model. Its `setup_anndata` method registers the spliced and unspliced layers, the constructor creates the model, and `train` runs with `max_epochs=500`, early stopping and a batch size of 256. Plotting the `elbo_train` history checks the training.

```python
scvi.model.VELOVI.setup_anndata(
    adata,
    spliced_layer="spliced",
    unspliced_layer="unspliced"
)

vae = scvi.model.VELOVI(adata)

vae.train(
    max_epochs=500,
    early_stopping=True,
    batch_size=256
)

vae.history["elbo_train"].plot()
```